Before connecting her payroll system, the owner of a print shop asks what employee details will show up on the sheet she reviews each pay period. The data that comes back holds more than hours and rates. The payroll-prep skill in Anthropic's small-business plugin notes that Gusto and QuickBooks Payroll payloads, meaning the data those connectors return, carry employees' SSNs, dates of birth, home addresses and bank or card numbers. The skill tells Claude to read past those fields and not to reproduce them in the run sheet, in the chat or in any rendered page. It points to a shared file, `../../shared/personal-data.md`, for this rule. What the print shop owner sees is the material she needs for approval: each person's hours by type, gross pay and any flags attached to that person.